**Choosing a replacement configuration**

A Claude API configuration that looked best during a measured latency search may fall under the quality bar, or exceed the limit on the second wait (an additional capped latency measure), once it runs in a fresh pass. A substitute takes its place and gets a re-run of its own. The substitute comes from the configurations tied with the failed one, or is the next eligible configuration, meaning one that clears the bar, holds the second-wait limit and fits the cost limit per task. This fallback belongs to the final re-run stage.